Genspark came out of stealth in mid-2024 as an AI search product. It then expanded into parallel search and into asynchronous deep research, which ran for several minutes and emailed the user a finished analysis. Co-founder and CTO Kay Zhu explained the limit of search in Anthropic's Genspark customer story: "If we positioned the product as search, it needed to return to the user in one second, or at most ten seconds." He added, "Ten seconds was too short for the system to do meaningful work."